Holding the request settings constant let Anthropic vary only effort, team structure and time prompts. The constants were streaming, a `max_tokens` value of 128,000, adaptive thinking left at its default, and production safety classifiers switched on. Three setups used one agent: `medium` (the default for Claude Opus 5.5), `low`, and `medium` given a time-matters sentence and an elapsed-seconds clock. Two used a lead-and-helpers team at `medium`, one given those additions and one not. These are the five Claude Opus 5.5 configurations in the Claude API elapsed-time experiments.